Two school administrators, both Claude Team owners, compare notes. Aiko's staff got a new combined interface in early December 2026 without her touching anything, while Paolo's staff saw no change.

The difference comes from the default-on rules for the unified Claude experience, labeled Chat and Cowork unified. It's on by default for new Team organizations. On December 1, 2026, it turned on by default for eligible existing organizations, a date that didn't apply to those with zero data retention. An owner's earlier choice of on, off, or "Keep disabled" stayed in place.

Paolo had made no choice, but Cloud code execution and file creation was off in his organization, so nothing turned on. Before his organization's deprecation date, turning that setting on activates the unified experience immediately, unless an owner has turned Chat and Cowork unified off in Organization settings > Capabilities.